**Q: I don't want a coding agent making up its own login flow every time someone asks for one. What's the recommended way to prevent that with Claude Code?**

Build a security pattern library. Anthropic's guide "Scaling agentic coding across your organization" uses that term for a repository of approved security patterns that Claude Code can reference. Authentication is the very example the guide gives: instead of letting Claude Code improvise authentication logic, a team provides tested, compliant examples that it should follow. In practice, you collect the patterns your organization has approved, keep them in the repository, and have Claude Code work from them.